Clicking **Rotate token** on an MCP tunnel in the Claude Console invalidates the current tunnel token and issues a replacement. It leaves cloudflared connections that are already established untouched, so the change can happen without interruption: rotate, redeploy the tunnel stack in your network with the new value, and allow the old connections to drain. Rotating requires the admin role in your organization, since the developer role can only view tunnel details. MCP tunnels on Claude Platform are in research preview.